**Q: I skimmed the Zoom plugin's WebSocket sample and I think it sends a heartbeat every half minute, only while the socket is open. Did I read that correctly?**

Yes. The example `ZoomWebSocketClient` in the partner-built Zoom plugin, kept in Anthropic's knowledge-work-plugins repository, sets a 30000 ms (30-second) interval and calls `ping()` on the socket only when `readyState` equals `WebSocket.OPEN`:

```javascript
startPing() {
  this.pingInterval = setInterval(() => {
    if (this.ws?.readyState === WebSocket.OPEN) {
      this.ws.ping();
    }
  }, 30000);
}

stopPing() {
  if (this.pingInterval) {
    clearInterval(this.pingInterval);
  }
}
```

The interval starts when the connection's `open` event fires. Two places end it by calling `stopPing()`: the `close` handler, which runs when the connection closes, and the `disconnect()` method, which you call to shut the client down.